# Forum Thread: "It Says Stable on Foundry, So Where Do I Add a Destination?"

**Question.** We call Claude on Microsoft Foundry. OpenTelemetry is marked stable for that platform, and I want to see every model run inside my Messages API requests. How do I turn on API tracing?

**Accepted answer.** The stable label applies to Claude's OpenTelemetry feature overall, and the feature has two parts: API tracing and SDK tracing. Microsoft Foundry is not among the platforms that support API tracing. Amazon Bedrock, Amazon Bedrock (bedrock-runtime), and Claude Models on Google Cloud (Google managed) are in the same position.

API tracing is supported in three places:

- Claude API
- Claude Platform on AWS
- Claude Models on Google Cloud (Anthropic managed)

On those, someone with the Admin permission switches it on by adding a destination through the Claude Console or the Admin API.

For your setup, look at SDK tracing, and confirm its platform availability first, since it has its own. It is configured in code: install the Anthropic SDK and register a tracer provider. No permission is required, whereas anything involving API tracing needs Admin.

SDK tracing will not give you the detail you asked for, though. On its own it shows Messages API requests and Sessions API requests. The individual model runs within a request come only from API tracing, and so do Managed Agents turns.

**Reply from another user.** Watch the Google Cloud names if you ever move. The Anthropic managed variant supports API tracing, and the Google managed one is not on that list.